AWS hosts three offerings with async tools for the Claude Messages API, and no two of them list the same models. Amazon Bedrock lists 10, Claude Platform on AWS lists 11, and Amazon Bedrock (bedrock-runtime) lists 13. Async tools let an application mark a slow tool call as running so that Claude keeps working until the outcome is sent. The bedrock-runtime offering has the longest of the three lists and also two limits: support comes through InvokeModel only, not Converse, and it isn't available in AWS GovCloud.